The `docx-js.md` tutorial in the resume-generator demo of anthropics/claude-agent-sdk-demos lists precomputed `columnWidths` values for tables made with the `docx` JavaScript library. They assume a Letter-size page with 1-inch margins, which gives 9360 DXA in total (DXA being twentieths of a point). Both presets divide that width into equal columns:

```javascript
columnWidths: [4680, 4680]       // 2 columns
columnWidths: [3120, 3120, 3120] // 3 columns
```